# Full content mode and storage on your observability platform

Full content is the OpenTelemetry content mode that puts model prompts and responses into spans from the Claude API and the Anthropic SDK (`content` in the SDK). Once those spans arrive, your observability platform stores the prompts and responses under its own access settings and its own retention settings. Check that those settings meet your organization's requirements when you use this mode.